`invitee_email` on a `claude_artifact_invite_accepted` activity, returned by the Compliance API endpoint `GET /v1/compliance/activities`, normally holds the address that the Claude artifact invitation was sent to. If the person accepted with an account whose address differs from the invited one, the field instead contains a placeholder that ends in `@accepted-by-link.invalid`. The invited address is still available in that case, on the `claude_artifact_invite_created` activity that has the same `claude_artifact_invite_id`.